**Turning a Python function into an MCP prompt**

A developer with tested instructions for rewriting documents in Markdown can make them available to clients of a Python Model Context Protocol (MCP) server. The instructions go into a function, such as `format_document`, and the prompt gets a name that clients will use, such as "format". What marks the function as a prompt, meaning a set of messages a client can retrieve, is the decorator placed on it in the server code: `@mcp.prompt`.